**A PowerShell command and a restart before rollout**

To prepare a Windows fleet for Cowork, Claude Desktop's agentic workspace, an administrator can open PowerShell with elevation on each device and run:

```powershell
Enable-WindowsOptionalFeature -Online -FeatureName VirtualMachinePlatform -All -NoRestart
```

The change becomes effective only once the device has restarted. This command is one example of how to turn on the optional Windows feature named **Virtual Machine Platform**, which administrators should have enabled on all devices ahead of deploying Claude Desktop for Claude for Government.